**Copying a setting from a results table**

To cut spending on a museum's visitor question service, a developer plans to copy the cheapest-looking model and setting from Anthropic's cost and intelligence results and ship it that afternoon. She has not tried it on real visitor questions.

Anthropic's benchmark comparisons for Claude Platform are meant as a guide, and developers should confirm them on their own tasks. Many of the benchmarks are public, and possible exposure in training can shift scores and costs unevenly.

She can build an evaluation, a set of visitor questions with checkable answers, and run this Claude API skill command in Claude Code from the directory that holds it:

```text
/claude-api hillclimb
```

The command searches for a cheaper configuration. She should hold out questions that the search never reads and repeat the baseline before the first change, so ordinary run-to-run variation is measured.